"Importing a claude.ai export needs a newer version of this app" appears when Amara, an operations assistant, tries to import her chats into Claude Desktop on third-party (3P). She starts looking for an installer.

No update or reinstall is needed. Only Claude Desktop versions before 4.23118.0 show this message, and the way past it is to get the app to download the current Claude CLI binary, the helper program that runs claude.ai imports and conversations. Amara does the following:

1. Close the import wizard.
2. Send any message in a new conversation or task.
3. Wait for Claude's reply, which can be slow while Claude Desktop downloads the current version of the binary.
4. Open the import wizard again.

If the message is still there afterward, she asks her administrator for help.